**What's the `version` key at the top of my Anthropic profile files? Is it the SDK release, and do I have to maintain it?**

It versions the file itself, and you don't need to maintain it. The field is a top-level string in `major.minor` format, for example `"1.0"`. You'll find it in both files of a profile: the config at `<config_dir>/configs/<profile>.json` and the credentials at `<config_dir>/credentials/<profile>.json`. The Claude SDK writes it automatically.

When you author a config by hand, the key is optional. Leave it out and the SDK treats the file as the current version. If you do include it, write it as a string:

```json
"version": "1.0"
```